"Thin payload" describes the body of every Claude Managed Agents webhook: Anthropic sends the event type and the IDs of the resources involved, and no copy of the resource itself. A handler therefore treats the delivery as a pointer and fetches the resource for its current state. In the Python SDK, with `event` being a verified `session.status_idled` webhook event, that fetch looks like this:

```python
data = event.data
session = client.beta.sessions.retrieve(data.session_id)
```